**Is a short page the last page?**

*I've always stopped paging once a response holds fewer items than my `limit`. Same trick for the Claude Compliance API?*

Use the end signal the API provides instead. Stop when `has_more` is `false`. The session endpoints are the exception: they return no `has_more` field at all, and they mark the final page with a `next_page` of `null`. In Python, with `body` as the parsed JSON response:

```python
def is_last_page(body, is_session_endpoint):
    if is_session_endpoint:
        return body["next_page"] is None
    return body["has_more"] is False
```

Until that check passes, copy the previous response's cursor into the next request: `next_page` on endpoints that take `page`, and `first_id` or `last_id` on endpoints that take `after_id` or `before_id`.